Three failing eval cases for a board-game rules helper on the Claude API involve trading sheep, wood and ore, so the developer drafts a prompt paragraph about those exact resources.

In eval hill-climbing, pasting specific nouns or phrases from train cases (the ones read while iterating) into the prompt is the fastest route to overfitting. The train score rises, and the held-out test cases, which involve other games, gain nothing. The test-set change against the starting point is the number that counts.

A change that generalizes describes the failure behavior rather than the failure content. The content here is sheep and ore. The behavior is that the app answers from the base rules when the player has mentioned an expansion. A rule such as "check whether the player named an expansion before answering" targets how the app fails, whatever the game.